`verify_changes` takes one argument, `file_path`, and returns one of three strings after an edit by the Claude API's text editor tool (`str_replace_based_edit_tool`). In this Python sample, a path ending in `.py` that parses yields "Syntax check passed". Any other path yields "No checks defined for this file type". An `OSError`, `SyntaxError` or `ValueError` yields a string that starts with "Verification failed: " and ends with the exception.

```python
def verify_changes(file_path):
    """Run tests or checks after making changes."""
    try:
        # For Python files, check for syntax errors
        if file_path.endswith(".py"):
            with open(file_path, "rb") as f:
                ast.parse(f.read(), file_path)
            return "Syntax check passed"
        return "No checks defined for this file type"
    except (OSError, SyntaxError, ValueError) as e:
        return f"Verification failed: {e}"
```